A hotel group drafts replies to guest reviews with the Claude API, and each eval case carries its review language as the first tag. The developer has the baseline scores open and is about to sort by them to divide cases into a tuning group and a held-back group.

For an eval that will be hillclimbed (improved through repeated rounds of change and re-scoring), baseline scores play no part in the train/test split. The split is drawn at random and stratified by `tags[0]`, so each language is represented on both sides and the two sets are the same population.

Baseline scores are used afterwards, as a check. He computes the baseline mean for train and for test and confirms that they agree within noise. If they differ by more than noise, he re-draws the split before round 1.